Where does a plugin's content go while Claude checks it for malicious behavior? It is handled in an isolated, secure environment set apart from the ordinary Claude sessions a person uses. This separation is part of how skill and plugin scanning works, the Enterprise-plan feature that inspects third-party skills and plugins at upload or edit time in Claude, Claude Cowork, and Enterprise plugin marketplaces.